**We're starting a Ruby project on Claude Fable 5.2. I assumed the API automatically hands a refused request to another model. Right?**

That assumption is wrong: refusal fallbacks on the Claude API are opt-in. A refusal fallback is another model that takes over a request after a refusal. If you don't configure one, a refused request simply stops, and the Anthropic Ruby SDK reports `stop_reason` as `:refusal`.

For that reason, new `claude-fable-5-2` code should include the server-side `fallbacks` parameter by default. It is a beta feature, set on the beta messages call with the beta header `server-side-fallback-2026-07-01` and a value such as `fallbacks: [{model: "claude-opus-4-8"}]`. On providers without server-side support, the Ruby SDK offers a client-side retry through `Anthropic::BetaRefusalFallbackMiddleware` instead.